**Glossary of terms met while planning Enterprise Frontier Safeguards**

Entries describe Enterprise Frontier Safeguards (EFS), in beta, as it applies to Claude Models on Google Cloud (Anthropic managed).

**Access Transparency.** A record of Anthropic personnel access to the data it covers, which can't be disabled after it starts. On this platform and on Claude Platform, it starts for a workspace when EFS is turned on, a customer-managed key is attached, or Anthropic Human Review is turned off. On Claude Platform on AWS, turning on EFS or attaching a customer-managed key starts it. Companies that offer EFS to customers have different rules solely in the organization carrying customer traffic.

**Business Associate Agreement (BAA).** An agreement with Anthropic that HIPAA readiness requires. It does not cover EFS. Holding one does not by itself prevent EFS on this platform, although it rules EFS out on two other platforms.

**Cyber Verification Program.** An Anthropic program that can be combined with EFS. Some access programs cannot, so tell your account team or Anthropic support which ones your organizations use.

**Eligible organization.** The only kind that can get EFS. Without Anthropic's approval, an organization applies first.

**HIPAA readiness.** An organization setting that makes the organization unable to get EFS.

**Internal use.** The permitted scope of EFS, unless Anthropic approves your company to offer it to customers.

**Legacy Zero Data Retention (ZDR).** An arrangement that calls for a new workspace, with the **Enterprise Frontier Safeguards** card selected at creation. The Claude Console blocks that card for existing workspaces on **Legacy ZDR**. A company that also has a BAA uses EFS in a new organization.

**Protected health information (PHI).** Data that must not be sent to an EFS workspace, because EFS is not HIPAA-eligible. PHI workloads need a separate organization with HIPAA readiness turned on.